**Keeping navigation working while developing with isolation headers**

Cross-origin isolation headers, COOP and COEP, give a Zoom Meeting SDK for Web page SharedArrayBuffer support, but they can also break navigation. The zoom-meeting-sdk-web skill reports that the official samples handle this during development by sending the headers only from a server on port 9998 that delivers meeting.html. Port 9999 hosts the main app and index.html without them, so navigation works normally, and it forwards `/meeting.html` requests through a proxy. The skill calls this arrangement the two-server pattern.

```javascript
// Main server (9999) proxies to meeting server (9998)
proxy: [{ path: '/meeting.html', target: 'http://YOUR_MEETING_SERVER_HOST:9998/' }]
```